**What a TRES-versus-DeBank discrepancy report contains**

Someone comparing TRES Finance balances with DeBank gets a report in five parts. Summary cards come first, followed by a filter bar (HTML only), one card per wallet, the wallets that were skipped together with why each went unvalidated, and finally Notes & Caveats. Two renderings are produced, one in HTML and one in PDF. This layout is defined by tres-asset-balance-validation, a skill in the TRES Finance plugin for Claude Code.